An operating partner at a buyout firm oversees a group of businesses that her firm owns, among them a logistics company and a software vendor. Several of their chief executives have asked her about using Claude, and she wonders whether Anthropic works with investors like her or only with each company separately.

Anthropic has a program for investors in her position, called the PE Partner program, where PE stands for private equity. Through it, Anthropic partners with private equity firms to drive Claude adoption and success in their portfolios, meaning the companies those firms have invested in. The partner in this arrangement is the private equity firm itself, and the intended result is that its portfolio companies take up Claude and do well with it. The program is presented on Claude's website at https://claude.com/contact-sales/pe-partner.